**What SEP-2260 requires of MCP servers**

SEP-2260, a Final Model Context Protocol (MCP) proposal created 2026-02-16, sets a MUST-level rule for three server-to-client requests: `roots/list`, `sampling/createMessage` and `elicitation/create`. A server sends them only in association with an originating client-to-server request. Processing a `tools/call`, a `resources/read` or a `prompts/get` is the kind of context that qualifies. The proposal records the accepted design, and the current MCP specification is authoritative for later changes.